`role` is the one body parameter of Update User (`POST /v1/organizations/users/{user_id}`), a beta organization endpoint in the Claude API. It states the new role for the User and has five possible values: `"billing"`, `"claude_code_user"`, `"developer"`, `"managed"` and `"user"`. Not every organization accepts all five, because the accepted values depend on the organization type.

```json
{
  "role": "user"
}
```